**An empty file list right after the agent finishes**

Sometimes a knitting-pattern generator reruns a whole job because it concludes that the agent wrote nothing. The check happens the instant the run goes quiet, and the pattern file turns up moments afterwards.

In Claude Managed Agents (beta), there is a brief indexing lag of about 1-3 seconds between the `session.status_idle` event and output files appearing in `files.list`. An empty result at that moment does not necessarily mean that there was no output. The fix is to retry the list once or twice. In TypeScript:

```typescript
import { setTimeout as sleep } from "node:timers/promises";

const list = () => client.beta.files.list({
  scope_id: session.id,
  betas: ["managed-agents-2026-04-01"],
});

let files = await list();
for (let i = 0; i < 2 && files.data.length === 0; i++) {
  await sleep(2000);
  files = await list();
}
```

The two-second pause is this app's own choice. Files mounted into the session also appear in the list, so skip entries that are not `downloadable`.